**I denied a tool call in Claude Code and expected a `tool_result` event with a failure status. Nothing arrived. Bug?**

That is the intended behavior. Claude Code logs the `claude_code.tool_result` OpenTelemetry event when a tool completes execution, and a rejected call never runs, so it produces no result event. Rejections are covered by the tool decision event (`tool_decision`), which is where to look for calls that were denied.

A tool that ran and failed is a different case: it does produce `claude_code.tool_result`, with `success` set to `"false"`. Because only executed calls appear, the event's `decision_type` attribute is always `"accept"`.